**`code_execution_20250825` alongside a custom skill**

`code_execution_20250825` is the tool type of the code execution tool, declared with the name `code_execution`. The `test_skill` helper in the Claude Cookbook custom Skills tutorial (published October 15, 2025, using the Anthropic Python SDK) includes it in the `tools` list of the same `client.beta.messages.create` request that carries the custom skill in `container`. A custom skill is a package of instructions, and optionally scripts and files, that you uploaded.

```python
response = client.beta.messages.create(
    model="claude-sonnet-5-5",
    max_tokens=4096,
    container={"skills": [{"type": "custom", "skill_id": skill_id, "version": "latest"}]},
    tools=[{"type": "code_execution_20250825", "name": "code_execution"}],
    messages=[{"role": "user", "content": test_prompt}],
    betas=["code-execution-2025-08-25", "files-api-2025-04-14", "skills-2025-10-02"],
)
```